**Q: Our tool dispatcher does exact `==` checks on string arguments, and our response handler dates from Claude Opus 4.1. What could bite us on Claude Fable 5.2?**

Two things apply to code coming from Claude Opus 4.1 or earlier. First, exact matching on a tool call's string parameters has to allow for trailing newlines. In Python, one way is to trim before comparing:

```python
if value.rstrip("\n") == "deploy":
    run_deploy()
```

Here `value` is the string argument, and `run_deploy` stands for your own function.

Second, your handler needs branches for two stop reasons, the values that report why a response ended: `refusal` and `model_context_window_exceeded`. Add explicit handling for each before you move traffic to `claude-fable-5-2`.